"Dig deeper" is a new button in a genealogy research app. Pressing it should make Claude put more work into the replies that follow in the same chat. The developer's first attempt appends "please try harder" to the user's text, and he cannot tell whether anything changed.

Per-message effort in the Claude API addresses this. Its request shape has two parts: a system message and a beta header. Several conditions govern whether it works, and `https://platform.claude.com/docs/en/build-with-claude/effort-per-message.md` spells them out. The page states where the system message must go in the conversation. It says when a change takes effect and how long it holds, which determines what the button can promise users. It lists the errors and restrictions to handle. It also names the platforms and models that support per-message effort, so he should verify his own deployment there before building.